An IT lead at a freight company has connected Claude Code to internal services for every developer. She worries that a plugin one developer installs could hide those tools from the model or rewrite their descriptions.

The sec-default mod prevents this. It is the security-default plugin that ships inside Claude Code, with source in `mods/sec-default` of the anthropics/claude-code repository. It hooks `tool.list`, the event whose answer is the session's tool pool for the model and for every agent.

At that event, three groups of tools are listed exactly as the organization's tiers listed them: the tools of its managed MCP servers, the tools of plugins it seats itself, and the tools of MCP servers those plugins' own manifests declare. Plugins a person installs sit in the user tier, and they can neither remove nor reword any of these tools.